By day a parks-department ranger watches an agent revise trail descriptions; by night the same PHP job runs from a schedule with nobody there. The developer searched the SDK for a function that decides held actions, found none, and is tempted to hard-code a yes.

With Claude Managed Agents, that decision belongs to the application. When a tool call pauses with the evaluated permission `ask`, the PHP loop calls a function that the developer writes, here `approve($event)`, and sends the verdict back:

```php
use Anthropic\Beta\Sessions\Events\ManagedAgentsUserToolConfirmationEventParams;

$client->beta->sessions->events->send($session->id, events: [
    ManagedAgentsUserToolConfirmationEventParams::with(
        result: approve($event) ? 'allow' : 'deny',
        toolUseID: $event->id,
    ),
]);
```

The function can ask a person or apply the developer's own rule. In the daytime it can prompt the ranger. At night it returns false, so the answer is `deny`. Answering `allow` to every paused call is never acceptable. This form needs PHP SDK 1.0.0 or later.